After an attestation on the Security posture page in claude.ai is cleared or replaced, a trace of the person who made it can still exist elsewhere. Deleting that person's account does not remove the trace, and deleting the whole organization does not remove it either. It identifies who attested but at no point includes the written comment. The place that can hold this separate record is the Activity Feed.